**Q: I'm new to this. Our org already has some ERP rules set up in Tres Finance. How does the Claude Code skill find out what they are?**

A: The tres-erp-rule-suggestions skill in the TRES Finance plugin reads them from the `erp` object and saves them to `existing_rules.txt`. It tells Claude to run this GraphQL query:

```graphql
query {
  erp(limit: 1) {
    results { id customRules defaultRule }
  }
}
```

The `customRules` field returns full structured rule objects, and `defaultRule` is requested alongside it. In the file, each rule is written out with three things: its name, a summary of its conditions, and its account assignments. The file sits in `data/<org_name>/` in your working directory.